**Our company runs Claude through a third-party model provider. Can we still extend the desktop app, and who decides what gets added?**

Yes, you can extend it. Claude Desktop on third-party (3P) supports three kinds of extension: MCP connectors, which link Claude to MCP (Model Context Protocol) servers; skills; and plugins, which bundle things such as skills, hooks, slash commands, sub-agents and MCP servers. The administrator makes two separate decisions. One is what the organization provides to people, such as managed MCP servers and the organization's own plugins. The other is what users may add for themselves in the app. Unless the administrator restricts them, users can add plugins, skills and local MCP servers on their own devices.